A marketing operations lead wants event attendees placed into her company's own automation and needs to know whether that counts as emailing them. The Common Room plugin's contact-actions skill uses `enroll_in_sequence` for three destinations besides ordinary sequences, and each behaves differently. A HubSpot workflow runs its own automation, such as property updates, tasks and emails, and Claude is told to describe it that way and not as an email send. A Salesloft AI email task is an email written by RoomieAI that the owner reviews and sends from Salesloft; enrolling sends nothing, because the rep sends it. A Salesforce campaign can start the customer's own automation. If her team runs on HubSpot workflows or Salesforce campaigns, what happens after enrollment depends on the automation they have configured.